An investment memo with an empty thesis and a blank summary table can be filled in from within Microsoft Word. Ask Claude to "Draft the Investment Thesis section with three points, pulling the numbers from the uploaded 10-K," or to "Populate the summary table with revenue, gross margin, and FCF for the last three years." These prompts illustrate finance memo drafting in Claude for Word, an add-in generally available on Pro, Max, Team, and Enterprise plans. Audit-critical documents need verification, and client-facing work needs human oversight.